**Adding plugins kept in a private github.com repository**

An Owner whose plugin marketplace lives in a private or internal repository on github.com brings it into claude.ai through one dialog. There the Owner authorizes GitHub when **Connect to GitHub** is shown, picks the repository, checks that **Sync automatically** is switched on, sets **Default access**, and finishes with **Create**. The dialog opens from **Organization settings**: on the **Plugins** page the button is **Add plugins**, and on the **Plugins & skills** page it is **Add**. Either one offers the option named **Sync from GitHub**.